A bioengineer has built a new imaging method, and the panel reviewing his proposal wants to know, "How much did we learn about biology?" His data show that the method works, yet they contain no new biological finding.

The scientific-problem-selection skill in Anthropic's bio-research plugin addresses this in its Optimization Function Selection reference. The panel is evaluating technology with basic science metrics. Technology development has its own axes: how widely the tool will be used and how critical it is for the application. The advice is to frame the work explicitly as technology development and to lead with: "This enables experiments that are currently impossible, which [X] labs need for [Y] applications." For the bioengineer, that means naming the experiments that cannot be done today, giving the number of labs that need them, and stating the applications they serve.